# Worked example: reclaiming storage from idle Claude Managed Agents sessions

A team runs self-hosted Claude Managed Agents on Kubernetes with the chart's defaults. It has 40 sessions that nobody archived, and 25 of them have had their sandbox pods stopped for more than 30 days.

**How much storage is held?** Every session gets a 10 GiB volume for `/workspace` by default, so 40 sessions hold 400 GiB. Stopped pods don't reduce that figure. A volume outlives its pod so that the session's files are there for the next message.

**What retention period fits?** The value `dispatcher.retentionDays` in `cma-values.yaml` allows the dispatcher, the component that gives sessions their sandboxes, to delete a volume after the sandbox has been stopped for the given days. It is `0`, meaning off, until changed. The team's sessions wait at most 10 days for a message, and its worst outage was 2 days. The value has to exceed the sum of 12, so the team picks 14:

```yaml
dispatcher:
  retentionDays: 14
```

**What happens on apply?** The clock doesn't start at zero. Days of being stopped before the change are counted, so the 25 long-idle volumes, 250 GiB in total, qualify immediately. Deletion can start within about 5 minutes, so the team copies needed files first.

**Is 14 days a guarantee?** It isn't, because the dispatcher can keep a volume past the configured period. For a session whose files must go, the team archives it.

**Does a release upgrade change the picture?** It can. The team's release may be one of the earlier ones that retain volumes of deleted sessions. Upgrading from one of those destroys such volumes for good, so the team would copy out wanted files before upgrading too.